The Common Room plugin's roi-attribution skill fixes the layout of an attribution report. It opens with a `Definition: …` line naming the agreed definition, followed by a headline. Next is a per-opportunity table with opp, domain, created, stage, amount, label, first touch (rep, action, date) and days from first touch to opp. A coverage note follows, giving the path, the slice and its exclusions, actions counted (successful only), domain caveats (multiple domains per company, subsidiaries, job changers, unmatched rows), $0 amounts, bulk-created opportunities and test records.